**I'm building a tiny MCP server that only exposes tools. Do I have to implement the entire protocol?**

No. The Model Context Protocol (MCP) specification, version 2026-07-28, makes three components mandatory: every implementation MUST support the base protocol (the core JSON-RPC message types), versioning, and the message patterns (request and response, multi round-trip requests, and subscribe and notify).

The other components are at the MAY level and depend on what your application needs. They are authorization for HTTP-based transports, server features (resources, prompts, tools), client features such as elicitation, and utilities such as argument completion and pagination. The design is modular so that an implementation can support exactly the features it needs. Your tools-only server can implement the three required components plus tools and leave out resources and prompts.